**Decision Guide: Choosing a Fund Skill in the Morningstar Plugin for Claude**

Four skills in the Morningstar plugin for Claude work on funds. A skill here is a named capability for one kind of request, and the number of funds involved is a useful way to choose among them.

**The starting point is a set of criteria.** Choose `fund-screener`. It is for screening funds or ETFs (exchange-traded funds) by Morningstar category, ratings, fees, assets, returns or risk.

**Two funds are under consideration.** Choose `fund-comparison`. It compares exactly 2 funds or ETFs, so a list of three falls outside its described scope. The Morningstar analysis it applies is structural-first: it opens with a structural snapshot in Markdown, supports targeted follow-up analysis, and can generate self-contained HTML output.

**One fund needs a broad summary.** Choose `fund-summarizer`. It is for summarizing a fund or ETF with Morningstar ratings, returns, risk, holdings, fees and caveats.

**One fund needs its Medalist Rating examined.** Choose `medalist-rating-analyzer`. It uses live Morningstar MCP data to analyze the fund's Morningstar Medalist Rating, including pillar scores. It fits requests to rate, analyze or look up a specific fund, and the fund can be given as a ticker, a name or a Morningstar ID.

The last two choices both concern a single fund. They differ in focus: `fund-summarizer` covers several aspects of the fund, while `medalist-rating-analyzer` centers on the Medalist Rating.